**RBAC Groups in the Anthropic Terraform Provider**

The Anthropic Terraform provider, developed in the GitHub repository anthropics/terraform-provider-anthropic, manages an Anthropic organization and Claude Managed Agents resources as code. Among its resources is `anthropic_beta_rbac_group`, which represents one RBAC (role-based access control) Group in the organization. The provider is public beta, pre-release software, and its README warns that continued development may bring breaking changes that require updates to a configuration.

Defining a group takes very little. The resource has a single required argument, `name`, a String holding the name of the RBAC Group. The documentation's example therefore sets nothing else, and it uses "Engineering" as a sample group name:

```terraform
resource "anthropic_beta_rbac_group" "example_beta_rbac_group" {
  name = "Engineering"
}
```

Uniqueness is not enforced on `name`. A name is consequently no guarantee of identifying one particular group, and each group also has its own ID.

That ID appears in `id`, one of five read-only attributes that the resource exposes and that a configuration cannot set. Two of them record time: `created_at` gives the moment when the RBAC Group was created, and `updated_at` gives the moment when it was last updated. Both are Strings formatted as RFC 3339 timestamps. The remaining two are `role_ids`, which lists the IDs of the RBAC Roles attached to the group, and `source_type`, which records how the group was created.